Stopping a Zoom WebSocket client from repeatedly disconnecting and reconnecting involves its token, its retry timing and its connection count. The access token should be refreshed proactively, and the client should then reconnect using the new token. Retries should use exponential backoff with jitter, in which delays lengthen and are slightly randomized. Each subscription should have just one active connection. These are the fixes given under "Disconnects / Reconnect Loops" in the WebSockets troubleshooting guide of the partner-built Zoom plugin for Claude, in Anthropic's knowledge-work-plugins GitHub repository.